# Glossary of Agent Skill authoring patterns

An Agent Skill is a folder whose `SKILL.md` file gives Claude instructions for a task. These five terms name recurring ways to write those instructions.

**Conditional workflow.** A procedure for tasks that contain a decision point. Its first step classifies the request, and routing lines then send Claude to the right branch:

```markdown
1. Determine the modification type:

   **Creating new content?** → Follow "Creation workflow" below
   **Editing existing content?** → Follow "Editing workflow" below
```

**Examples pattern.** Input/output pairs placed in the Skill, used the same way as in regular prompting. It fits Skills where the quality of the result depends on seeing samples, because a pair conveys style and level of detail more clearly than a description alone.

**Feedback loop.** The cycle "run validator → fix errors → repeat", which greatly improves output quality. In a Skill with code, a script acts as the validator. In a Skill without code, a reference document plays that role.

**Separate workflow files.** The remedy for workflows that have become large or complicated, with many steps. The author moves them into their own files and tells Claude to read whichever file matches the current task.

**Template pattern.** An output format supplied in the Skill, with strictness matched to the need. Strict requirements, such as API responses or data formats, call for "ALWAYS use this exact template structure". Where adaptation is useful, the lead-in becomes "Here is a sensible default format, but use your best judgment based on the analysis".